**Was tl;dv already analyzing hundreds of meetings at once with Claude when its case study came out?**

No. In Anthropic's case study on tl;dv, analyzing hundreds of meetings at once was something the meeting intelligence company looked forward to. The figure it was starting from was 30 meetings analyzed at once. tl;dv was excited about using Claude's expanding capabilities, particularly longer context windows, meaning more text that the model can take in at one time. It saw those longer windows as the way to more comprehensive multi-meeting analysis, going from 30 meetings to hundreds.